**Q: What command tests whether an HTTPS server survives the Claude Desktop older-servers change? Our users go through a proxy.**

Use `openssl s_client` in a Bash terminal with OpenSSL version 3 or later, run from your users' network. Replace `git.example.com:443` with your server's name and port:

```bash
openssl s_client -connect git.example.com:443 \
  -cipher ECDHE+AESGCM -groups P-256:P-384:P-521 \
  </dev/null 2>&1 | grep -E 'Cipher is|sigalg'
```

Because your users reach the server through a proxy, add the proxy right after `s_client`, as in `-proxy proxy.example.com:8080`. Run the command again after each change that you make to the server. The check applies to Claude for Government and Claude Desktop on third-party (3P), and on macOS it needs an installed OpenSSL, since the built-in LibreSSL can give wrong results.